Blank Metal is an AI-native engineering firm founded in 2025. Its business is helping enterprises take AI from pilot to production. Anthropic's customer profile lists it as a small professional services company located in North America, and the team numbers 30 people. Before Blank Metal deploys anything for a client, it runs its own operations on Claude, Anthropic's AI model.